A freelance translator who works alone hears about an automation tool from a friend at a startup. He wonders whether it is meant only for companies with staff and engineers, or whether a one-person business fits too. CodeWords, the AI workflow automation platform that Agemo built with Claude, counts people like him among its users. According to Anthropic's case study on the company, CodeWords serves solopreneurs and freelancers who need powerful automation tools. Its other main group is non-technical professionals in operations, marketing and administrative roles at startups and small businesses. Both groups build their automations through conversational AI chat, so the translator would not need a programming background to use the product.